A platform engineer has been burned before by helper tools that carried an outdated list of command options. She also works in a multi-tenant environment and sometimes runs sessions where nobody is at the keyboard to answer questions. She asks whether an Endor Labs helper for Claude Code accounts for any of this.

The setup skill in the Endor Labs Agent Kit plugin addresses both concerns, according to the plugin's marketplace listing. For the options problem, the skill fetches current scan options from the Endor Labs documentation, so that the latest flags and capabilities are available. For her working conditions, the skill includes special handling for multi-tenant environments and for non-interactive sessions. The same skill also covers installing endorctl, the Endor Labs CLI, when it is missing, authenticating, and running scans.